**Using an administrator's own OAuth client for a managed MCP server**

Some identity providers require an OAuth client that the organization registers itself. To make Claude Desktop use such a client, the administrator puts its client ID in the MCP server's entry of the MDM or bootstrap configuration, under the key `oauth.clientId`. The client's redirect URI decides whether more is needed. When it points at `localhost`, the entry also sets `oauth.callbackHost`. When its port isn't the default `53280`, the entry also sets `oauth.callbackPort`.